**Q: I'm new to this and planning a couple of road trips. With the Turo plugin for Claude, do I have to know the exact make and model I want before I ask for anything?**

No, you start from your plans. According to Turo's listing in the Claude marketplace, you describe your trip to Claude and receive tailored vehicle recommendations in seconds. The listing offers two examples of the kind of need you might bring up: an SUV for Tahoe, or a convertible for the coast. You could tell Claude, for instance, that you are heading to Tahoe and need an SUV. The promise of tailored results "in seconds" is the listing's own claim, as is its stated aim of helping you "find the perfect vehicle for your trip."